**Q: I updated Claude Code and a few Bash commands now stop to ask me first. Is my config broken?**

Probably not. Claude Code 2.1.326, released November 16, 2026, tightened its Bash permission checks. After that release, some commands ask for approval before they run, and the same commands are refused outright in situations where no one is there to answer the prompt. The release also tightened permission checks in Code Mode, so more sandboxed commands there ask first or are refused. If an unattended run started failing on a shell command after you moved to 2.1.326 or later, this change is a possible cause. You can confirm which version you have installed with:

```bash
claude --version
```